# Timeline of one streamed request that uses Claude's regex tool search

This timeline follows a Messages API call with streaming enabled. The request includes `tool_search_tool_regex`, a server-side tool that lets Claude find deferred tools (those marked `defer_loading: true`) by pattern, and the user has asked about the weather.

**Step 1: the search opens.** A content block of type `server_tool_use` starts, carrying an ID and the search tool's name.

```sse
event: content_block_start
data: {"type": "content_block_start", "index": 1, "content_block": {"type": "server_tool_use", "id": "srvtoolu_xyz789", "name": "tool_search_tool_regex"}}
```

**Step 2: the pattern arrives.** It comes as `partial_json` within an `input_json_delta`. A regex pattern can run to 200 characters at most; the BM25 variant accepts queries of up to 500.

```sse
event: content_block_delta
data: {"type": "content_block_delta", "index": 1, "delta": {"type": "input_json_delta", "partial_json": "{\"pattern\":\"weather\"}"}}
```

**Step 3: silence.** The stream pauses while the search executes.

**Step 4: results appear.** A new block, at index 2 here, delivers the matches in its `content_block_start` event. Its `tool_use_id` repeats the `srvtoolu_...` ID from step 1, and each `tool_reference` names a tool in `tool_name`.

```sse
event: content_block_start
data: {"type": "content_block_start", "index": 2, "content_block": {"type": "tool_search_tool_result", "tool_use_id": "srvtoolu_xyz789", "content": {"type": "tool_search_tool_search_result", "tool_references": [{"type": "tool_reference", "tool_name": "get_weather"}]}}}
```

**Step 5: work resumes.** Claude continues with the discovered tools, in this case `get_weather`.

**Step 6: accounting.** Although the search appeared as a `server_tool_use` block, `usage.server_tool_use` holds no tool search field, because tool search is not metered as a separate server tool. The `get_weather` definition that was loaded into context is counted in input tokens, the same as any other tool definition.